Identical code behaves differently on two machines at a craft brewery. On a laptop, its hop-supplier research bot finishes long web searches. On the production server, it returns partial findings and reports no error.

The installed Claude SDK versions are the thing to compare. Long server-side tool use can end in `stop_reason: "pause_turn"`, meaning the API's server-side sampling loop hit its iteration limit. Whether the tool runner, the SDK's beta helper for the tool loop, resumes that turn depends on the release:

- **Python:** `anthropic` 1.1.0 and later resume by themselves.
- **TypeScript:** `@anthropic-ai/sdk` 0.121.0 and later resume by themselves.

Earlier releases end the runner on a paused turn and return it as the final message, with no error. On those, handle `pause_turn` in a manual loop: append the response unchanged as an assistant message, resend, and cap the resumes.